Opening a flagged message in a homework-help app's support tool suddenly fails as unauthorized. The developer searches the secrets store for a broken API key and finds that this code path never sent one.

Nothing is missing. In the Claude Platform Compliance API, a flagged message read that sends an access token needs no API key. When that read returns a 401, the token is the cause: it is invalid, expired or revoked.

This differs from the usual meaning of a 401 on the Compliance API, which is that a Compliance Access Key (`sk-ant-api01-...`) or Admin API key (`sk-ant-admin01-...`) doesn't authenticate. Re-enabling or recreating keys addresses that case and has no bearing on a token-based read. The developer turns to the access token that the tool sent, and keeps the `request-id` response header in case the problem has to go to support.